A logistics company's platform engineer inherits a Claude Enterprise MCP tunnel. Whenever the shipment-tracking tools act oddly, she is tempted to rerun the installer's setup and clear out old certificate entries, just to be safe.

For MCP tunnels in Claude Enterprise, neither action is routine maintenance. Running setup again and revoking a certificate authority (CA) are repair actions, and she should do them only when a step or fix sends her to that repair. A vague symptom isn't such a step.

When a repair does call for work on the tunnel's page, an Owner opens it, meaning someone with the Owner or Primary Owner role. That person goes to **Organization settings > Tunnels** in claude.ai, at https://claude.ai/admin-settings/tunnels, and opens the tunnel from there. If the engineer holds neither role, she asks an Owner to do that part.